**A user connects a data source ten turns into a chat**

Picture an assistant built on the Claude Messages API with `claude-opus-5-6`. Ten turns in, the user links an analytics database, and the application learns only then what a query tool should look like. No matching entry exists in `tools`, so a reference has nothing to point to. The application can append a system message that carries the tool's name, description and input schema in full. The same method handles a schema that changes later. This is defining a tool by value in a `tool_addition` block, a beta capability enabled by the `inline-tools-2026-09-15` header.